The message panel in an aquarium supplier's quoting app stays blank. Its developer defined a `send_to_user` tool, which shows the tool's input to the user verbatim mid-task, yet the agent on Claude Fable 5 finishes whole jobs without touching it.

The definition alone is not sufficient. Claude Fable 5 rarely calls this tool unless the system prompt instructs it to, so the tool should be paired with language like this:

```text
Between tool calls, when you have content the user must read verbatim (a partial deliverable, a direct answer to their question), call the send_to_user tool with that content. Use send_to_user only for user-facing content, not for narration or reasoning.
```

The second sentence guards against the opposite problem. A draft quote belongs in the panel, while narration and internal reasoning do not, since over-calling the tool for content not meant for the user defeats its purpose.